**user_impersonation** is the **Delegated** permission of **Azure Cognitive Services** that the Entra ID app registration needs for Claude Desktop on 3P (third-party) with Microsoft Foundry. It makes the Microsoft Foundry resource accept the issued token. All three sign-in flows (device code, browser and broker) need it. Add it under **API permissions** with **Add a permission**. The app requests it as this scope:

```
https://cognitiveservices.azure.com/.default
```

After adding the permission, select **Grant admin consent**. In tenants that disable user consent, sign-in fails with error code `AADSTS65001` until consent is granted.